A research coordinator at a small AI safety nonprofit is filling in next quarter's budget spreadsheet. One row reads "free credits from Anthropic, amount?" and a colleague has penciled in a large guess.

The figure to plan around is $1000. When an application to Anthropic's External Researcher Access Program succeeds, Anthropic applies $1000 in API credits to the account. The program serves researchers working on AI safety and alignment topics that Anthropic considers high priority.

A larger amount is possible, but Anthropic approves higher quantities only in rare special cases, so the colleague's guess doesn't belong in the budget. The coordinator should also mark the row as conditional on approval, and note that the credits pay for API use and not for the Claude web app.